**Q: Blurry charts in Slack. How does claude-tag-oncall avoid them?**

Resolution is the first safeguard. The charts reference in Anthropic's claude-tag-oncall plugin requires every chart to be saved at 200 dpi or more, because the common default of 100 dpi looks blurry in Slack. The second safeguard is a visual check. Claude is told to open the saved PNG and look at it before posting, confirming three things: nothing is clipped, no labels overlap, and the takeaway is visible at Slack preview size. Both rules apply to all three chart shapes the plugin defines, which are the time chart, the volume graph and the ingress/egress graph.